**Other agents read from the same memory store as one that went off the rails. I've paused it on our self-hosted Claude Managed Agents server. What else should I do about memory?**

Treat the store as still writable. The worker holds a token that can write to the memory store for up to an hour after the pause, and this stays true when the agent's status has reached `paused`.

Take two actions. Carry out all the steps for stopping the sandbox, without skipping any. Then audit the memory changes to see what was written, including anything from the hour following the pause.